Thinking generated while a summary is still being written needs to remain valid once that summary enters the conversation. To protect it, a Claude API application should not keep sending the old full history after the summary block has come back. The very next request should already carry the block in place of the messages it covers. This use-it-on-the-next-request guidance is the final step of the swap in background compaction (async compaction), which is in beta.